**Q: One colleague says Claude's web domain filtering is still beta, another says it isn't. Who's right?**

Each of them could be, because the status depends on the API. Web domain restrictions, meaning the `allowed_domains` and `blocked_domains` lists on the `web_search` and `web_fetch` tools, have two statuses:

| API | Status |
| --- | --- |
| Messages API | Available |
| Managed Agents | Beta |

A colleague who sets the lists on a tool in a Messages API request is using an Available feature. One who sets them on a Managed Agents toolset is using a Beta feature and must send the `managed-agents-2026-04-01` beta header. The model does not decide the status, since both APIs support the feature for all models.